Aiko administers Zoom Phone for a call center and is writing a tool to review how roles are set up. It should list all roles, show each role's targets, open one role's information and edit a role when needed. She wants the shortest correct set of OAuth scopes, the permission strings the tool requests.

Three scopes are enough for those four endpoints, per the granular scopes reference in the Zoom plugin from Anthropic's knowledge-work-plugins repository. List phone roles and List phone role targets both map to `phone:read:list_roles`. Get role information maps to `phone:read:role`, and Update a phone role maps to `phone:update:role`. Each is written with an `:admin` or `:master` suffix:

```
phone:read:list_roles:admin
phone:read:role:admin
phone:update:role:admin
```